`WebSearchTool20250305` and `WebSearchTool20260318` are two web search classes in the Anthropic Java SDK for the Claude API, and they cover different cases. `WebSearchTool20250305` is the one for older Claude models, for Vertex, and for Foundry deployments hosted on Azure. `WebSearchTool20260318`, found in `com.anthropic.models.messages`, is a variant with dynamic filtering for Claude 4.6 and later models, including Fable and Mythos. Web search is a non-beta feature, so a request carrying `WebSearchTool20260318` goes through `client.messages()`.